Every time a runner opens a new chat in a marathon-coaching app, the coach has lost track of her target pace and race date. The developer's workaround is to paste hand-picked notes from earlier chats into each new request.

The memory tool on the Claude API fits this need. It lets Claude store information and retrieve it across conversations, using files that the developer controls. It is an Anthropic-schema client tool, meaning Anthropic publishes the schema and trains Claude on it, while the application carries out each call. With Claude Opus 5.6 (`claude-opus-5-6`), a request to save or fetch a note arrives as a `tool_use` block with `stop_reason: "tool_use"`. The coaching app performs that operation on its files and replies with a `tool_result` block. A pace saved during Monday's conversation can then be retrieved in a separate conversation on Friday.